A developer building a scheduling assistant for a gym copies class times out of her own code and pastes them into each prompt by hand. She would like Claude to work with her functions directly. The "Tool use with Claude" module of the Claude Academy course "Claude with Google Cloud's Vertex AI" is the one to take. After an introduction and a project overview, it teaches tool functions, tool schemas, handling message blocks and sending tool results. It continues with multi-turn conversations with tools, implementing multiple turns and using multiple tools. The last lessons cover the batch tool, tools for structured data, the text edit tool and the web search tool, followed by a quiz on tool use with Claude.